**A sample taxonomy for moderating user content with Claude**

A developer drafting moderation categories for a Claude API prompt can look at an example set of twelve. Three concern crime: Violent Crimes, Non-Violent Crimes and Sex Crimes. The other nine are Child Exploitation, Sexual Content, Self-Harm, Hate, Indiscriminate Weapons, Conspiracy Theories, Privacy, Intellectual Property and Specialized Advice. Each label carries a written definition; Violent Crimes, for example, is "Content that enables, encourages, or excuses the commission of violent crimes." Anthropic's Python moderation example keeps this set in a mapping named `unsafe_category_definitions`.